`stop_reason` is the first field to read in a Claude Messages API response, ahead of `content`. When its value is `refusal`, a safety classifier declined the request, and any output that did arrive should be thrown away. The user then sees either the `explanation` from `stop_details` or a message written by the developer.

```python
# Python SDK
if response.stop_reason == "refusal":
    details = response.stop_details
    explanation = details.explanation if details else None
    print(explanation or "This request was declined.")
```